**Finance wants a worst-case number. We're A/B testing thinking budgets on live cached traffic through the Claude API, so how much cache loss do I forecast?**

Forecast losing all of it. The thinking settings and the effort level form part of the prompt that Claude receives, so altering them alters what is cached. Treat any change between requests to the thinking type (`thinking.type`), the budget (`budget_tokens`) or the top-level effort as invalidating the whole prompt cache: tools, system prompt and messages.

Real results can be milder. A type or budget change always misses on messages, but whether tools and system prompt miss depends on the model, and top-level effort changes also vary by model. Full invalidation is the assumption to plan around.